**Q: How did ThoughtSpot pay for Snowflake's inference API?**

It applied the purchase to its existing Anthropic commitment through Claude Marketplace, which lets companies with such a commitment direct part of it toward partner tools. That meant ThoughtSpot's product team could start building with the API on budget already set aside. Francois Lopitaux, SVP Product Management at ThoughtSpot, put it this way in Anthropic's September 23, 2026 article: "We applied a commitment we'd already made, so the purchase came out of budget we'd already approved." At the time of that article, using an Anthropic commitment this way was in limited preview.